As of February 2026, version 2.13.2 was the current release listed in the Zoom plugin's cobrowse get-started guide. A site that wants exactly that release ends its CDN URL with `js/2.13.2`. One that prefers the newest patch at or above 2.13.0 and below 2.14.0 ends it with `js/2.13.x` instead. Both forms are the semantic versioning options for loading the Zoom Cobrowse SDK.